**Our federation rule was set up for one workspace and now a second team wants it. Do I have to make a duplicate rule?**

No duplicate is needed. In Anthropic's Admin API, each Workload Identity Federation rule has a workspaces subresource that controls the workspaces in which the rule can mint tokens. It is the way to add workspaces after creation.

```
GET    /v1/organizations/federation_rules/{rule_id}/workspaces
POST   /v1/organizations/federation_rules/{rule_id}/workspaces
DELETE /v1/organizations/federation_rules/{rule_id}/workspaces/{workspace_id}
```

`GET` lists the workspaces, `POST` adds one, and `DELETE` removes the one named in the path. This list returns the full set without pagination, so there is no cursor to follow. Remember the target as well: a service account must be a member of a workspace before federated tokens can act in it.